Connecting Ontora to Claude involves signing in with an Ontora account and selecting which workspaces to connect. The connector offers two connections, EU and US, and the user picks the one that matches the region where the workspace is hosted. What the user can reach through Claude is governed by their Ontora workspace membership and permissions.